**Porting a permit-filing bot from Python to TypeScript**

Rewriting a building-permit filing bot in TypeScript, a contractor wonders whether the settings she passed to the Python classes carry over. They do. The constructor options of the beta browser and computer toolsets have the same meaning in both SDKs, and three of them apply to both toolsets.

| Python | TypeScript | Purpose |
| --- | --- | --- |
| `configs` | `configs` | It sets which members (the toolset's individual tools) are enabled. |
| `confirm` | `confirm` | It is the callable that approves or refuses each call. |
| `tool_configs` | `toolConfigs` | It sets fields for the `tools` entry, such as `cache_control`. |

Of these three, only the last is spelled differently. Her old plan to disable a member halfway through a filing won't work in either language, because no option can be changed after construction. Each value has to be decided when the instance is created.